**Q: I asked Claude to change a mod it wrote earlier in my Claude Code session. An error showed up in the transcript, but Claude seems unaware of it. Why?**

Claude doesn't see that line; only you do. When a change to a mod Claude wrote in the current session can't load, the transcript shows the mod's name followed by one of these:

```
This mod's change didn't load, so the earlier version is still running: <reason>.
This mod didn't load, and the earlier version is no longer running: <reason>.
```

The first means the previous version is still active, and the second means it has stopped. In either case, copy the whole line, including the reason at the end, and paste it into your next message when you ask Claude for a fix.